**Design note: routes out of a self-hosted Managed Agents sandbox**

*Scope:* Claude Managed Agents (beta), one sandbox per session on Kubernetes, using Anthropic's `cma-sandboxes` Helm chart.

*Concern:* Prompt injection can lead an agent to send what it reads to any address that its sandbox can reach. This note lists the routes that the chart leaves open.

**Direct connections.** Out of the box, the chart's network policies deny private ranges, the cloud metadata server, and the entries in `egress.clusterCIDRs`. The rest of the public IPv4 internet is reachable.

**Name resolution.** The host allowlist mode, `egress.mode` set to `fqdnGke` on GKE with Dataplane V2, doesn't keep the default's list of blocked ranges. It accepts any address that a listed name resolves to, so the list should hold only hosts with DNS you trust. Data can still leave inside DNS lookups.

**Node ports.** Whatever the cluster type, the policies don't extend to ports on which the cluster's nodes listen. You own node isolation.

**The Claude API.** Code running in the sandbox can call `api.anthropic.com` with a Developer API key of its own. Through those calls it can use features that contact other servers, the MCP connector among them. The chart controls which hosts are reachable and has no say over what is sent to them, so it doesn't close this route.

*Control for the API route:* Place a proxy outside each sandbox, and have it forward only that session's calls to the API. Block all other paths to the API. The NVIDIA OpenShell sandbox example in the `anthropics/claude-quickstarts` repository demonstrates this with a spawn script, a script that launches one sandbox per work item.